**A Claude plugin for investing and business challenges**

Advisors who want help in Claude with investing challenges and business challenges have a marketplace entry described in those terms. Its tagline offers tools to help solve both kinds of challenge, and the plugin behind it can be added to Claude from the page. The entry sits among the Claude marketplace's plugins under the address claude.com/marketplace/plugins/invesco-for-advisors, and its name is Invesco for Advisors.